Folder trust in Claude Code was tightened in version 2.1.341. Demo mode (`IS_DEMO`) and background sessions began asking for it. The prompt can be skipped by setting this key to `true` in `~/.claude.json`, using `/` in Windows paths:

```
projects["<path>"].hasTrustDialogAccepted
```

Claude also began asking before it uses an untrusted worktree of another repository, such as a submodule. In VS Code, chats start only in folders that the user trusts, and that rule includes the home folder.